To look up one registered external OIDC identity provider when its `fdis_...` ID is already known, send a GET request to `/v1/organizations/federation_issuers/{federation_issuer_id}` on the Claude API. Each request returns the one issuer that the ID identifies. Authentication has to be an `org:admin`-scoped OAuth access token, since Admin API keys are refused. This operation is named Get Federation Issuer, and the Claude API reference lists it among the beta organization endpoints.